Priya supports forty consultants who restart their laptops several times a week. Before rolling out mail and calendar access in Claude, she wants to know whether people will face a Microsoft login every morning, and where their credentials end up.

With the local Microsoft 365 connector, a server built into Claude Desktop on 3P that runs on each user's device and calls Microsoft Graph directly, a restart does not force a new sign-in. The connector's Microsoft Entra tokens persist across app restarts, so users are not asked to sign in again each session. They are kept on the device itself, and Claude Desktop encrypts them using the operating system's secure storage. If Priya configures more than one connector entry in `managedMcpServers`, each entry has its own token store.